# Briefing: the Zoom plugin's RTMS environment-variable reference

**What it is.** The GitHub repository anthropics/knowledge-work-plugins contains a partner-built Zoom plugin for Claude, whose purpose is planning, building and debugging Zoom integrations. Within the plugin, the RTMS skill carries a reference file at `skills/rtms/references/environment-variables.md`, titled "Zoom RTMS Environment Variables".

**How it is organized.** The file has three parts. A table of standard `.env` keys states when each key is required, what it is used for and where to find it in Zoom Marketplace. A list of optional connection-tuning variables follows. A closing note gives one piece of deployment advice.

**The optional tuning variables.** There are seven, listed by name only, and their prefixes fall into three groups:

- Three begin with `RTMS_CONNECTION_`: `RTMS_CONNECTION_TIMEOUT_MS`, `RTMS_CONNECTION_MAX_ATTEMPTS` and `RTMS_CONNECTION_RETRY_DELAY_MS`.
- Two begin with `RTMS_RECONNECT_`: `RTMS_RECONNECT_MAX_ATTEMPTS` and `RTMS_RECONNECT_BASE_DELAY_MS`.
- Two begin with `RTMS_KEEPALIVE_`: `RTMS_KEEPALIVE_INTERVAL_MS` and `RTMS_KEEPALIVE_TIMEOUT_MS`.

All seven sit under the heading "Connection tuning (optional)". The standard keys differ in that each carries a condition that makes it required, either a credential mode or the validation of events.

**The deployment advice.** The note reads: "Choose one credential mode per deployment: OAuth or Video SDK credentials." A team configuring Zoom RTMS by this reference therefore selects one of those two credential types for each deployment.